Aisha is building a virtual fitness class app and cares only about the moment a session is joined. She writes a class that handles that one event, and the compiler refuses to create it:

```
error C2259: 'MyDelegate': cannot instantiate abstract class
```

Her class derives from `IZoomVideoSDKDelegate`, the callback interface of the Zoom Video SDK for Windows. The Build Errors Guide in the Zoom plugin (in Anthropic's knowledge-work-plugins repository) says the error means that not all pure virtual methods, which a derived class must define, have been implemented. All 80+ methods are required, and unused ones get empty bodies:

```cpp
class MyDelegate : public IZoomVideoSDKDelegate {
public:
    // Implement all methods, even if empty
    void onSessionJoin() override { /* your code */ }
    void onSessionLeave() override {}
    void onError(ZoomVideoSDKErrors, int) override {}
    void onUserJoin(IZoomVideoSDKUserHelper*, IVideoSDKVector<IZoomVideoSDKUser*>*) override {}
    // ... all 80+ methods
};
```